Suppose your verdict service applies one policy to conversations, a second to tool calls, and a third to files. With Inference hooks (Claude Enterprise only), it can pick the policy by reading a single string. A governed inference request arrives labeled `"prompt"`, a model response holding tool calls arrives as `"tool_call"`, and a file under a file check arrives as `"file"`. That label is the JSON body's top-level `type` field. Write a graceful fallback branch too, because your AI security server may meet a value it doesn't recognize.